An engineer maintains a customer service bot in which a separate helper agent handles product returns, and she wants to know what it looks like to let the main agent do that work directly. The support-desk example in Anthropic's GitHub repository anthropics/single-agent-loop-kit keeps a recorded run that shows this. Its first change, stored under `results/v1/` and described in `change.md`, folded the returns subagent into the main agent.

Two things replaced the subagent. A returns skill is loaded on demand. The tools for returns work are called by the main agent itself: `get_order`, `check_return_eligibility` and `create_return`. The README advises reading this example run after one's own audit, because its plan gives away the verdicts on each subagent.